Gareth's workstation has three drives, and Claude Code has told him that it can't refresh his login because the disk holding its config directory is full. Before deleting any of his architectural renderings, he wants to know which drive the message means.

The Claude Code config directory is `~/.claude`, located in the user's home directory, unless the `CLAUDE_CONFIG_DIR` variable is set. The error text names only the default, with the words `~/.claude by default`.

Gareth therefore checks whether he has set `CLAUDE_CONFIG_DIR`. If he hasn't, the drive to clear is the one that holds his home directory's `~/.claude`. If he has, the config directory is wherever that variable places it, and he frees space on the disk holding that location. Afterwards he sends his message again.